A solo founder's coding assistant has a home-made routine for long chats: a script estimates length, asks the model for a recap and splices it into the message list. He keeps adjusting when it fires, and he worries about cuts that separate a tool call from its result.

Anthropic's first-party Claude API already provides a robust, tested version of this technique, called compaction: summarizing a conversation that nears the context window limit and reinitiating with the summary. It covers the parts he has been patching by hand:

- automatic triggering at a token threshold
- a typed content block that slots natively into the conversation
- correct tool-use pairing

Adopting it means he has no orchestration infrastructure to build. The usual limits still apply: the summarizer model runs, which costs inference, and the summary may drop specific numbers or exact phrasing.